The owner of a kitchenware store asks his developer a pointed question about their back-office agent: if a price change is proposed in the morning and approved in the afternoon, are the limits checked only once, at the start?

In the merchant agent from Anthropic's repository anthropics/commerce-agents, they are checked twice. Every merchant write is staged, meaning held until a person approves it. The function `check_guardrails`, in `changes.py` of the `merchant_agent` package, runs when a change is staged and runs again when the change is applied. The guardrail limits are set in `MerchantAgentConfig`. The same `changes.py` module also holds `ChangeLedger`, which is in-memory. The developer can show the owner both pieces in that one file.